**Reading a 400 from a batch listing request**

When a request to list Message Batches on the Claude API fails with HTTP status 400, the field to check in the response body is `error.details.error_code`. For List Message Batches (`GET /v1/messages/batches` in the beta API reference), that field can hold `organization_on_hold` or `claude_code_key_creator_not_member`. Error handling should not stop at those two, because every method, this one included, can also produce the API's general HTTP errors.